The `apiKey` option of the `Anthropic` constructor tells the Anthropic TypeScript SDK which key to use for the Claude API. A client that sets it explicitly looks like this:

```typescript
const client = new Anthropic({
  apiKey: process.env["ANTHROPIC_API_KEY"]
});
```

The value shown, the `ANTHROPIC_API_KEY` environment variable, is also what the SDK uses by default. The option can therefore be dropped, and `new Anthropic()` reads the key from that same variable.